An engineer at a hardware supplier has a search tool that sometimes finds one part and sometimes a dozen. He is thinking of adding an input to the tool so it can choose between a detailed view and a scrolling row.

The widget-templates reference of the `build-mcp-app` skill, in the mcp-server-dev plugin of anthropics/claude-plugins-official, recommends forking the layout by item count instead. When `items.length === 1`, the widget shows a detail/PDP layout for that single item; with more than one, it shows the carousel, a horizontal scroll rail of cards. The choice is made in the widget's JavaScript, which keeps the tool schema flat:

```javascript
app.ontoolresult = ({ content }) => {
  const { items } = JSON.parse(content[0].text);
  if (items.length === 1) {
    /* detail/PDP layout */
  } else if (items.length > 1) {
    /* carousel */
  }
};
```

His tool needs no extra layout input.